**Q: Scoping a client project. Can Claude Opus 4.5 or Claude Opus 4.6 produce the front end of a serious web app, and is there a catch I should plan for?**

Both Claude Opus 4.5 and Claude Opus 4.6 build complex, real-world web applications, and their frontend design is strong. The catch is what happens when nobody gives design direction: models can fall back on generic patterns. Users have nicknamed the resulting look "AI slop."

Plan for it by putting design guidance in your system prompt. Anthropic's prompting guide supplies a snippet for encouraging better, more distinctive front ends. Its opening lines read:

```text
You tend to converge toward generic, "on distribution" outputs. In frontend design, this
creates what users call the "AI slop" aesthetic. Avoid this: make creative, distinctive
frontends that surprise and delight.
```